**Q: `claude-opus-5-6` just returned a `tool_use` named `wait` with an empty input. What does it mean, and is the API holding a socket open for me?**

That is the wait tool of async tools on the Claude Messages API, declared in `tools` as `{ "type": "wait_20261101", "name": "wait" }`. Claude calls it when a slow tool that you answered with `status: "running"` is still unfinished and Claude has nothing else to do or say until the result arrives:

```json
{ "type": "tool_use", "id": "toolu_02", "name": "wait", "input": {} }
```

No socket is held. During the wait, no request is open and the API keeps no connection open. The waiting happens in your application: leave the `wait` call unanswered until the slow tool finishes, then send the next request.